Amazon Bedrock, where Claude Managed Agents is available in beta, has its own permission policy defaults. An agent toolset or MCP toolset that a request sends without a permission policy receives `auto`, under which the server determines whether to allow a call, deny it, or ask you. Where `auto` isn't available, the toolset receives `always_ask`, and each call waits for approval.